**Review my handler: one branch per block type?**

*My Python code for the Claude API advisor tool (beta) has a case for each block `type`, and every advisor response lands in the same case. Bug on my side?*

It's working as designed. Whichever advisor model answered, and whether the consultation succeeded or failed, the block type is `advisor_tool_result`. Use that only to locate the block, then go one level down and switch on the type of its `content`:

```python
for block in response.content:
    if block.type == "advisor_tool_result":
        c = block.content
        if c.type == "advisor_result":
            print(c.text)
        elif c.type == "advisor_redacted_result":
            pass  # encrypted_content: keep the block for replay
        elif c.type == "advisor_tool_result_error":
            print(c.error_code)
```

Plaintext advice is in `text`, encrypted advice is in `encrypted_content` (replay only), and failures report an `error_code`.